A surprising number during an incident should be checked before anyone reports it as a finding. Anthropic's claude-tag-oncall plugin, which provides oncall skills for Claude Tag, gives Claude a written routine for that moment: go through the list titled "Is it real?" or the one titled "Common measurement traps", depending on which applies, and only then post. Both lists live in `references/checklists.md`, a reference for the `incident-investigate` skill in the claude-tag-plugins repository on GitHub.